Tomasz maintains a Zoom chat integration for a furniture retailer. After every restart it forgets who authorized it, and now and then one incoming event gets handled twice. He has been keeping everything in memory.

The Team Chat / Chatbot deployment guide of the partner-built Zoom plugin, in Anthropic's knowledge-work-plugins repository, recommends a persistent store for production, meaning storage that survives a restart. It lists three things to keep there:

- OAuth tokens, for the Team Chat API
- installation state, for the Chatbot API
- idempotency keys for webhooks, in order to "avoid double-processing"

An idempotency key identifies a webhook so that the app can tell it has already handled that one. For Tomasz, persisting the tokens or installation state addresses the forgetfulness, depending on which API he uses, and persisting the keys addresses the duplicates. The guide does not prescribe a particular database.